Dariela builds a warehouse assistant in Go. Midway through a long conversation, the assistant needs an extra tool for looking up shipments, and her plan is to append it to `runner.Params.Tools` between turns.

In the Anthropic Go SDK's tool runner (`client.Beta.Messages.NewToolRunner`, which loops between Claude and your tools), that edit does not work well. The runner keeps its conversation on a message thread by default, and `Params.Tools` cannot be changed between turns on a thread. With `DisableThread: true` the edit is possible, but it invalidates the prompt cache for the whole conversation.

Four runner methods change the model's tools and keep the cache: `AddTools`, `AddToolParams`, `RemoveTools` and `RemoveToolsByNames`. They leave `Params.Tools` as it is and announce the change to the model in a `role: "system"` message. Requests must include the `inline-tools-2026-09-15` beta, which Dariela has to add herself. She then calls:

```go
runner.AddTools(shipmentLookupTool)
```